**Q: What does the risk table look like in the aia-generation default AIA, and is "AI hallucination" an acceptable entry?**

"AI hallucination" on its own is not acceptable. The default AI impact assessment (AIA) template in the aia-generation skill, from the ai-governance-legal plugin in anthropics/claude-for-legal, wants each risk tied to the specific design. Section 8, Risks and mitigations, uses this table:

```markdown
| # | Risk | Likelihood | Impact | Mitigation | Status | Owner |
|---|---|---|---|---|---|---|
| 1 | [specific risk tied to this design — not "AI hallucination" generically] | L/M/H | L/M/H | [specific control] | Done / Planned / Gap | [name] |
```

Every row rates likelihood and impact as L, M or H, names a specific control, gives its status as Done, Planned or Gap, and assigns an owner. An assessment of the residual risk after mitigations follows the table.